Sofia is automating how her software company handles support tickets. She cannot decide whether to lay out fixed steps, such as sorting a ticket and then drafting a reply, or to give Claude more room to work out what to do. Her prototype is a pile of if-statements with no clear design.

The "Agents and workflows" module of the Claude Academy course "Claude with Google Cloud's Vertex AI" covers this design question. It has lessons on three workflow types: parallelization workflows, chaining workflows and routing workflows. It then moves to agents and tools and to environment inspection, and its last lesson is Workflows vs agents.

Routing and chaining are the lessons closest to Sofia's sort-then-draft idea, while Workflows vs agents speaks to her main decision. This is the eighth module, and its quiz comes just before the course's final assessment.